**Allow once, Always allow, and Deny for messages between projects**

**Allow once**, **Always allow**, and **Deny** are the choices Claude offers the first time you message another Claude Code project. Claude shows you the message and asks before sending it.

- **Allow once** sends this message.
- **Always allow** sends this message and lets the two projects message each other from then on.
- **Deny** doesn't send the message.

Projects are in public beta. Messaging is available on Pro, Max, and Ultra plans, and on Team and Enterprise plans after an Owner turns it on.